The error hierarchy of the Anthropic TypeScript SDK (`@anthropic-ai/sdk`) has several levels. `AnthropicError` is the parent of `Anthropic.APIError`. Below `APIError` are the subclasses that the SDK throws when a connection to the Claude API fails or when a response carries a 4xx or 5xx status. A further parent and child pair covers timeouts: `APIConnectionTimeoutError` extends `APIConnectionError`, so a check for `APIConnectionError` also matches a request whose final attempt timed out.